**Design note: aggregation thresholds in Clio**

*Context.* Anthropic analyzes data in an aggregated, privacy-preserving way to learn about the real-world impacts of AI systems and the usage patterns of its products, while protecting user privacy and keeping sensitive information confidential. Clio is one system built on this approach. This note covers Clio as used for research and for aggregate analysis of product usage, and it does not describe the separate version that Anthropic runs to improve its safety systems, whose results can be linked to accounts.

*Scope of analysis.* Insights from these runs address broad, aggregate patterns only. The behavior of a particular individual or customer is never the subject of analysis.

*Safeguards on results.* Clio layers multiple privacy safeguards over what it reports. Among them are minimum aggregation thresholds and automated verification. Their shared goal is that results disclose nothing about individuals, and the goal extends to small groups of customers as well as single people.

*What a threshold requires.* An aggregation threshold in Clio demands that each insight represent a meaningful diversity of users and inputs. Both parts count: the requirement names the variety of users behind an insight and the variety of inputs. This guards against anyone identifying one person's specific usage patterns.

*Sharing outside Anthropic.* The thresholds matter beyond internal study, because Anthropic may share insights about how its AI systems are used with external audiences or with the public, as a way to advance its mission. What it shares is aggregate and privacy-preserving, and the diversity requirement applies to each insight.